**`iat` versus `nbf` in agent tokens**

`iat` is the claim to count from when your service limits the lifetime of agent tokens issued by self-hosted Claude Managed Agents. After an upgrade from 0.17.0 or earlier, tokens also carry `nbf`, whose value is 15 seconds before `iat`. Treat `nbf` as optional for as long as a rollback remains possible: the old release doesn't send it, so a verifier that insists on it wouldn't find it in that release's tokens.